**How polling MCP clients discover schema changes**

Push and webhook subscribers can be sent a termination signal when an event type breaks, but a polling client cannot, because the server holds no subscription for it. SEP-3415, the Model Context Protocol (MCP) Events extension (Final, created 2026-10-05), leaves two routes for an in-place schema change. By default the client notices the next time it calls `events/list`. Optionally, the server embeds a schema epoch in its cursors and rejects an outdated cursor with the `Unsupported` error. Removal needs no extra mechanism, since `NotFound` is what `events/poll` already returns for a removed name.